Bash code execution has its own result types in the Claude Messages API. A `bash_code_execution_result` reports `stdout`, `stderr` and `return_code`, and lists files as `bash_code_execution_output` items with a `file_id` in its `content` array. The only alternative is a `bash_code_execution_tool_result_error`. Either object becomes the `content` of an outer block that adds `tool_use_id` and optionally `cache_control`, and that outer block has the type `bash_code_execution_tool_result`.

```json
{
  "type": "bash_code_execution_tool_result",
  "tool_use_id": "TOOL_USE_ID",
  "content": {"type": "bash_code_execution_tool_result_error", "error_code": "unavailable"}
}
```